**Q: I attach a lot of files to my Claude chats and have several connectors on. I'd like the connectors to take up less space. Which option should I pick, and what do I give up?**

Choose **Only when a chat needs them** in the **Connectors in new chats** menu, found under **Settings > Capabilities** on claude.ai or in the Claude desktop app. With this option, Claude searches for a connector tool, meaning an action it can take in the connected service, when your request calls for it. That leaves more room in the chat for your messages and files. The cost is that Claude may take an extra step first, before it uses the tool.